**Q: People are going to quit my study or switch groups, and we want to look at the data partway through. Does the sample size part of the clinical-trial-protocol skill's template deal with any of that?**

It covers both. Under Section 9.2 of `FDA-Clinical-Protocol-Template.md`, in Anthropic's anthropics/healthcare repository, the protocol must state the anticipated impact on study power of dropout rates, withdrawal, cross-over to other study arms, missing data and similar problems. The template cross-references Sections 9.4.2 and 9.4.3, on the primary and secondary endpoint analyses, for this item. If interim analyses are planned, the protocol must also give the method for adjusting the sample size calculations for them, and the template points to Section 9.4.6, Planned Interim Analyses.